**Where does a platform report apparent CSAM?**

Jurisdiction decides where a platform built on Anthropic's API reports child sexual abuse material (CSAM). Platforms operating outside the US should check their local reporting requirements, and national hotlines are listed in a directory kept by INHOPE. For a US-based platform, actual knowledge of apparent CSAM triggers a legal duty to report. That report goes to the CyberTipline of the National Center for Missing & Exploited Children (NCMEC), which platforms can access once they register with NCMEC. Legal counsel should confirm the exact obligations.